**I add a workspace to a federation rule by passing the rule ID first, so I figured taking it off again starts with the rule ID too. Is that right for the Anthropic TypeScript SDK?**

No, the first argument changes for removal. On the beta resource `client.beta.organization.federation.rules.workspaces`, `list` and `add` take `federationRuleID` first, but `remove` takes `workspaceID` first. Its signature is `remove(workspaceID, { ...params })`.

```ts
const ruleWorkspaces = client.beta.organization.federation.rules.workspaces;

await ruleWorkspaces.add(federationRuleID, { ...addParams });    // rule ID first
await ruleWorkspaces.remove(workspaceID, { ...removeParams });   // workspace ID first
```

The `remove` call sends DELETE /v1/organizations/federation_rules/{federation_rule_id}/workspaces/{workspace_id}, so the URL still contains both IDs even though only the workspace ID is positional. It returns a `WorkspaceRemoveResponse`, unlike `add`, which returns a `BetaFederationRuleWorkspace`.